**How to add `bump-plugin-shas` to a marketplace repository**

`bump-plugin-shas`, a composite GitHub Action from anthropics/claude-plugins-community, gives a plugin marketplace a nightly, bot-free refresh of the commit SHAs pinned for its external entries. It works as the companion of `validate-plugins`. The example workflow in its README looks like this:

```yaml
# .github/workflows/bump-plugin-shas.yml
name: Bump Plugin SHAs
on:
  schedule:
    - cron: '23 7 * * *'
  workflow_dispatch:

permissions:
  contents: write
  pull-requests: write

jobs:
  bump:
    runs-on: ubuntu-latest
    steps:
      - uses: actions/checkout@v4
      - uses: anthropics/claude-plugins-community/.github/actions/bump-plugin-shas@<PINNED-SHA>
        with:
          marketplace-path: .claude-plugin/marketplace.json
          max-bumps: 20
```

**Pin the action.** Replace `<PINNED-SHA>` with a commit SHA. The README says to always pin this way and never to use `@main`. The step comes after `actions/checkout@v4`.

**Set the triggers.** The example runs on the cron schedule `'23 7 * * *'` and also declares `workflow_dispatch`.

**Grant two permissions.** `contents: write` and `pull-requests: write` are all the workflow needs. There is no app to install and no secret beyond the default token, and the `github-token` input defaults to `${{ github.token }}`.

**Check the defaults.** `marketplace-path` defaults to `.claude-plugin/marketplace.json`. `allowed-hosts` defaults to `github.com gitlab.com bitbucket.org`, the same SSRF (server-side request forgery) allowlist that `validate-plugins` uses. `npm-registry` is empty unless you supply an internal mirror.

**Pin the CLI.** `claude-cli-version` defaults to `latest`, but the README says to pin it in your workflow.